**"Still running" at a `compaction` block: definition and consequence**

An async call on the Claude Messages API counts as still running at a `compaction` block when its latest result before the block has `status: "running"`. The block comes from threshold compaction with the `compact_20260112` edit. For such a call, retain the messages that precede the block, even after the call ends. With them in place, the call accepts later results as usual, whether or not the block has a summary. With them removed, a request carrying a later result of that call returns a 400 error.